**Questions and answers on Mercari's ASDD and Agent Harness**

*Where were ASDD and the Agent Harness presented?*

Yu Nakai presented them at Code w/ Claude 2026, in the session titled "Toward human-on-the-loop: How Mercari is transforming our software development into AI-native".

*What does ASDD stand for?*

It stands for Agent-Spec Driven Development. Mercari built it, along with an Agent Harness.

*Why did Mercari build the two?*

The purpose was to shift from Human-in-the-Loop to Human-on-the-Loop. The first term names the way of working that Mercari was moving from, and the second names the one that it was moving toward.

*Was a measured result reported?*

Yes. According to the session's description, ASDD and the Agent Harness lifted PR (pull request) throughput about 1.6x for high-AI-usage engineers.

*Does the 1.6x figure cover every engineer at Mercari?*

The description stated it only for engineers with high AI usage, and it gave the number as an approximation, written "~1.6x".

*What changed about the agents themselves?*

The same description said that ASDD and the Agent Harness turned individual-bound agents into team-shared ones. In other words, agents that had been tied to one person became agents that a team shared.

*How broadly did that change apply?*

It was described as applying across the SDLC, the software development lifecycle.